Priya runs her company's Slack setup, and one morning the assistant in the #billing channel is gone. Nobody on that team remembers removing it.

The Compliance API activity feed shows whether a Claude Code agent was removed directly or as a side effect. Priya queries the deletions:

```
GET /v1/compliance/activities?activity_types[]=ccr_agent_deleted
```

On the channel agent's event she reads `cascaded_from_agent_id`. When it is set, it names the Slack workspace's dedicated agent whose deletion attempt took this agent with it. On a direct deletion it is unset.

A value there does not prove that the workspace agent is gone too, because the parent's own deletion may have failed after the cascade committed. To confirm, Priya looks for a separate `ccr_agent_deleted` event whose `agent_id` equals the `cascaded_from_agent_id` she found.